To show a headline metric with its label, its current figure and its change, a dashboard needs elements that JavaScript can locate. One id convention handles this: the figure gets an id like `kpi-revenue`, and the change line gets that id plus `-change`, giving `kpi-revenue-change`. The three divs, classed `kpi-label`, `kpi-value` and `kpi-change`, sit inside a `div.kpi-card`. This is the KPI card pattern of the build-dashboard skill (`/build-dashboard`) in the data plugin of anthropics/knowledge-work-plugins.

```html
<div class="kpi-value" id="kpi-revenue">$0</div>
<div class="kpi-change positive" id="kpi-revenue-change">+0%</div>
```